A school administrator named Gareth left a comment for Claude on the term-calendar page that Claude had published from the staff Slack channel. He mentioned `@claude`, asked for a date to be moved, and heard nothing back. He is tempted to request a brand-new page from scratch.

With Claude Tag there is a simpler step: ask in the Slack thread that published the page. A message there reaches Claude whether or not it is still watching the page for comments, and Claude can pick the page back up from the link that it posted. Gareth opens the thread and writes:

```text
@Claude move the parent evening on the calendar page you linked above to the following Thursday.
```

The existing page can then be updated instead of being rebuilt.